**Switching off the built-in `/ship` and `/steward` together**

One setting disables the built-in `/ship` and the built-in `/steward` at once, provided you run Claude Code v2.1.331 or later. That helps when you have custom skills or commands with those names and don't want them overridden. Add the following `env` entry to your settings, and restart Claude Code once it's saved. It gives the value `"1"` to the environment variable `CLAUDE_CODE_DISABLE_SHIP`.

```json
{
  "env": {
    "CLAUDE_CODE_DISABLE_SHIP": "1"
  }
}
```